One to five words is the recommended length for the name of each choice that a Claude Code slash command offers its user. Those few words should be specific and descriptive, and jargon should not appear unless context accompanies it. This is the "Clear labels" advice for options of the AskUserQuestion tool, given in interactive-commands.md, a reference file of the command-development skill in the plugin-dev plugin (anthropics/claude-plugins-official).